An operations engineer at a sporting-goods shop worries that a merchant assistant might call its secondary analysis model again and again within one reply. She wants to know where that is bounded.

Anthropic's anthropics/commerce-agents repository sets the bound in code. A second model call there is a delegate (a `DelegateExtension`), and delegates are run by `_run_delegate` in `commerce_common/execution.py`. That function caps delegate calls per turn at `max_delegate_calls_per_turn`.

This is separate from `max_tool_iterations` in `commerce_common/config.py`, which limits tool rounds: after that many rounds the runtime forces a round without tools. For the number of delegate calls in a turn, the value she should look at is `max_delegate_calls_per_turn`. The cap sits in the execution code, which fits the commerce-architecture skill's rule that caps are not enforced in prompt text alone.